Code that calls Claude through a cloud platform may receive a refusal with a credit token but no indication of whether the partial response can be continued, because some of those platforms can omit the indicator. Recovery under the fallback credit beta (header `fallback-credit-2026-07-01`) continues the response on the other model anyway and holds back only when the value is explicitly `false`. The indicator lives in `stop_details` and is named `fallback_has_prefill_claim`. With `details = response.stop_details`, the Python test that covers both the true case and the missing case is `if details.fallback_has_prefill_claim is not False:`.